`chatway-ai-reply-assistant` is a skill in WooCommerce Customer Support by Chatway, a plugin in the Claude marketplace. It drafts and sends customer replies, drawing on two inputs: conversation history and the user's Chatway knowledge base. The skill's description says to use it when asked to answer live chat conversations or support tickets, or to prepare reply drafts.